Translating an entire board-game rulebook in one go, a localization tool sees Claude's stream close in the middle of chapter nine. Nothing crashed: the response ran into its output limit. On other days, a long job runs into the server's time limit.

Resumable Messages, in beta on the Claude Messages API, addresses both endings. If the request enables it, a stream that reaches `max_tokens` or the server timeout finishes with a stop reason. The place to look next is the `message_delta` event, the event near the end of a stream that carries `stop_reason`. When it contains a resumption token, the tool can resume the stream and collect the remaining chapters.

Two checks belong in the code. The token should be tested for rather than assumed, since resuming depends on its presence. The tool also needs a path for `timeout_error`, which is how the server timeout ends in some cases.